A financial analyst named Keiko has months of chats and several projects in a personal Claude account tied to her work address. Her employer is gathering those accounts into its own organization, and she is about to leave on a long trip.

What she is facing is a Claude Enterprise domain claim. Each member with a personal account on the claimed domain picks one of two options: bring existing conversations and projects into a new account in the organization, or start fresh. The choice has to be made within the 30-day window that begins when the admin initiates the claim. Anyone who hasn't chosen by the close gets a fresh account by default.

Since Keiko wants her history, she chooses to bring it over before she leaves. She first exports her custom skills, which don't transfer under either option.